An engineering manager has approved temporary compatibility code for a Zoom Phone integration and asks her team how they will know when older response fields stop appearing, and what happens to that code afterward. The operational notes in the Zoom plugin's Phone API Service Pattern example, in Anthropic's knowledge-work-plugins repository, give two pieces of advice. First, add explicit logging whenever a fallback field is encountered; the notes name `call_logs` and `call_path`. Second, remove the fallback path once the migration is complete. One such fallback sits in the example's `getCallHistory` function:

```javascript
data.call_history || data.call_logs || []
```

The sample functions contain no logging, so the team adds it themselves at points like this one. The resulting log entries show whether the old fields still arrive, and the fallback is deleted when the migration is finished.